Claude for Legal artifacts, the interactive tools such as trackers and dashboards that Anthropic introduced on October 28, 2026, support collaboration inside and outside an organization. A legal team can work on one with colleagues across the business or with outside clients and partners. Anthropic says the sharing settings ensure privacy and support ethical walls between teams.